A reviewer checking a finding in Claude Security (beta, Enterprise plans) can confirm which branch and commit were scanned, and which files and line ranges are cited per repository, under "Evidence". Claude's reasoning about the exploit scenario, preconditions, and impact sits in "Why Claude believes it". The attacker's route to reaching and exploiting the issue is laid out in "How the attack works". Guidance for resolving the problem is under "How to fix". The description of the issue and its importance, sometimes with an attack path diagram, is "What Claude found".